Farm advisers in rural areas use a Windows video app to talk with growers, and their connections vary a lot. Wen, the app's only programmer, wants a signal indicator and has to decide how many states it should show.

In the Zoom Video SDK for Windows, connection quality is described by the `ZoomVideoSDKNetworkStatus` enum. The Windows API reference that ships with the Zoom plugin for Claude (repository anthropics/knowledge-work-plugins) lists five values, all with the prefix `ZoomVideoSDKNetworkStatus_`:

```cpp
enum ZoomVideoSDKNetworkStatus {
    ZoomVideoSDKNetworkStatus_Good,
    ZoomVideoSDKNetworkStatus_Normal,
    ZoomVideoSDKNetworkStatus_Poor,
    ZoomVideoSDKNetworkStatus_Bad,
    ZoomVideoSDKNetworkStatus_Connecting
};
```

Four of them read as quality grades: `Good`, `Normal`, `Poor` and `Bad`. The fifth is `Connecting`. Wen assigns a bar level to each of the four grades and draws a separate symbol for `Connecting`, so the indicator has a picture for all five values.